Thirteen tools become available to Claude through one code intelligence connector in the Claude marketplace. Six have "search" in their names: `commit_search`, `deepsearch`, `deepsearch_read`, `diff_search`, `keyword_search` and `nls_search`. Two begin with "list": `list_files` and `list_repos`. The remaining five are `compare_revisions`, `find_references`, `get_contributor_repos`, `go_to_definition` and `read_file`. Together these make up the tool set of the Sourcegraph connector.